Building, sharing, optimizing and controlling AI agents across a whole company are the four activities that one Claude Marketplace listing uses to describe its product. That product is Gumloop, which the listing places in the category "AI agent platform" and marks as "Powered by Claude." The description covers both the teams that create agents and the IT staff who set limits on them.